A matter slug in the `litigation-legal` plugin (anthropics/claude-for-legal) is the short identifier for one matter. Slugs are lowercase, use hyphens and end with the year, and the matter's folder under `matters/` has exactly the same name as its slug. The plugin's `matters/_README.md` gives samples such as these:

```
acme-v-us-2026
ftc-inquiry-2026
```

According to that README, including the year makes the slug stable even if a similar matter arises later.